# Briefing: Semgrep's use of Claude in Amazon Bedrock

**Who.** Semgrep is a small cybersecurity company based in North America. Anthropic's customer case study reports that it uses Claude in Amazon Bedrock to power many of its AI-assisted features, which help developers detect, filter and fix code vulnerabilities. A central aim is to minimize false positives, meaning alerts that do not point to a genuine security risk and that waste engineering time.

**Reported results.** According to the case study, with Claude Semgrep:

- confidently labeled 20% of security findings as safe to ignore, with a 92% agree rate among users and a 96% agree rate among security researchers;
- processed and analyzed thousands of security findings for customers every day;
- saw Claude outperform GPT-4o, its previous top-performing model, in two of its most important evaluations, by 16% in false positive detection and by 17% in component tagging.

The only Claude version that the case study names is Claude 3.7 Sonnet, and it does not tie these figures to a specific version.

**Why Amazon Bedrock.** Semgrep frequently works with customers in industries that have strict data governance requirements. Amazon Bedrock provides a secure way to reach foundation models like Claude within private environments, such as an organization's Amazon Virtual Private Cloud (VPC). Co-founder Drew Dennison explained the choice: "Security and privacy are non-negotiable for us and our customers. The ability to access Claude through Amazon Bedrock—within a secure, compliant setup—gives us the flexibility we need without compromising on performance."